`created_at`, `updated_at` and `archived_at` are read-only String attributes of the `anthropic_beta_environment` data source in the Anthropic Terraform provider (public beta). Each holds an RFC 3339 timestamp. `created_at` records when the environment was created, and `updated_at` records when it was last updated. `archived_at` records when it was archived and is null if the environment is not archived.

```text
created_at   (String)  RFC 3339
updated_at   (String)  RFC 3339
archived_at  (String)  RFC 3339, or null if not archived
```